**Eligibility list version and Configure: two quick fixes**

**Eligibility list version** and **Configure** are Claude Console controls that a platform meets when offering Enterprise Frontier Safeguards (EFS) to customers. If **Eligibility list version** doesn't offer the version you matched a customer against, first match that customer against the newest eligibility list. If **Configure** is missing from the **Programs** page, check your organization's access to EFS.